A Claude Code skill folder can bring its own agents, hooks and MCP servers if it is loaded as a plugin. To allow that, put a `.claude-plugin/plugin.json` file inside a skill folder in the personal location (`~/.claude/skills/`) or the project location (`.claude/skills/`). The project case works only after the workspace trust dialog is accepted, and neither case works when an administrator has blocked skills-directory plugins. The resulting plugin is named `<name>@skills-dir`.